Caching responses is the wrong way to keep the endpoint that supplies Claude Desktop's configuration reachable, since those responses are per-user and contain credentials. Redundancy should come from infrastructure: place several replicas or regions behind a load balancer, and give the database a read replica if your configuration data is stored in one. This guidance applies to the bootstrap server, the self-hosted HTTPS endpoint that devices reach through `bootstrapUrl`.